**Q: I'm new to MCP and keep seeing "URL mode elicitation". What problems was it meant to solve, and who asked for it?**

URL mode elicitation lets an MCP server send the user to a URL in the browser for an interaction that bypasses the MCP client. It was introduced by Model Context Protocol proposal SEP-1036 (created 2025-07-22, status Final), which drew on community discussions #475, #234 and #284 and on the #auth-wg working group on Discord. The community identified four needs:

- collecting credentials securely without exposing them to the client
- external authorization patterns that are separate from MCP authorization
- support for payment and subscription flows
- clear security boundaries and trust models

As a finalized proposal, SEP-1036 doesn't reflect later changes, and the current MCP specification holds the authoritative requirements.